**Offering a separate 1M choice in the Claude Desktop on 3P picker**

Users of Claude Desktop on third-party (3P) may see a model listed twice, with one name ending in **1M** and the words **1M context window** under it. That extra choice works only if the deployment accepts 1M-token requests for the model, and the provider fails its requests if not. An administrator who has confirmed support creates it by setting `supports1m` to `true` in the model's `inferenceModels` entry, replacing the placeholder ID here:

```json
{
  "inferenceModels": [
    { "name": "<model-id>", "supports1m": true }
  ]
}
```